A request shaped like "find me [title] at [company type]" asks Claude for a targeted list. With the Lusha plugin connected, such a list of contacts or companies is built from Lusha's B2B data, and verified phone numbers come back together with emails. Of the six components included in the plugin, the one that handles this list building is called `prospect`.